**Q: Where does the length limit for advisor answers go? I can't find a knob that applies only to the advisor model.**

It goes on the tool itself. On June 2, 2026, the advisor tool on the Claude API gained a `max_tokens` parameter. You set it inside the advisor tool's definition in the request's `tools` array, so the path is `tools[].max_tokens`.

The value caps how much the advisor model writes in each call, so it applies per advisor call. The parameter was added for workloads that don't need full-length advisor responses. For those, a cap brings two gains: lower latency and lower output token cost.